Someone looking for how Claude Tag reaches Sentry might expect an MCP server or a connector that an individual member has on claude.ai. Neither describes it. The errors and stack traces that Claude brings into threads come through requests to Sentry's HTTP API, made with Claude's own credential. The piece that makes those API calls possible is the Claude Tag Sentry connector.